**How do participants actually reach a Perspective AI study?**

There are three routes for a study that Claude launches through the Perspective AI connector. It can go out as a shareable link, it can be embedded in your own product, or it can be shared with invited participants. Perspective AI runs customer research as AI-moderated conversations, so whichever route you pick, the participant ends up talking with an AI interviewer. For the invitation route, Claude is able to create invite links for participants through the connector.